A Claude Tag API update to a Bundle's GitHub repositories replaces the write access list, the read-only list, or both, but two restrictions can block it. The first concerns the organization: those with restricted changes, which include organizations storing data outside the US, can't add repositories. The second concerns the Bundle: some can be changed only in claude.ai. The API is a beta offered to Claude Enterprise organizations alone.